The "Ask Claude" intent is a standalone feature of Claude for iOS that lets a person ask Claude questions or give it tasks without opening the Claude app. It is an App Intent, available on iOS 18 and above, and it can be reached from four places: Spotlight search, Siri, the Share menu, and any app that supports iOS intents. Messages sent this way count toward the user's overall usage limit.